The Zoom plugin's iOS Video SDK lifecycle guide ends its operational sequence with teardown. Step six instructs an iOS app to clean up its delegates, the callback-receiving objects it attached during initialization, and its session resources when it exits a Zoom Video SDK session. In the guide's flowchart this is the final stage, labeled "Leave and cleanup." The plugin is partner-built and lives in the anthropics/knowledge-work-plugins repository on GitHub.